No single multiplier works when estimating what cached input costs across Claude models, so the model has to be checked first. Claude Fable 5 charges 10% of its base input price for a prompt caching read, the rate for models outside the two lower tiers. Half that rate, 5%, applies to Claude Sonnet 5.5, Claude Sonnet 5.6, Claude Opus 5.5 and Claude Opus 5.6. The lowest tier, 2.5%, covers cache reads on Claude Mythos 5.1, Claude Fable 5.1, Claude Mythos 5.2 and Claude Fable 5.2.